**How fast does a retention change reach the local session endpoints?**

*We're about to alter our custom conversation retention period, and I need to know what my export job will see.*

A change has two separate effects on Compliance API local sessions, the Claude Enterprise sessions that run on users' machines. The first concerns what is returned: from the moment the setting changes, the endpoints stop serving activity older than the organization's current period. Shorten it, and older activity leaves the responses right away.

The second concerns storage. Every captured message is kept for whichever period was in force at its capture. Content that has already expired stays gone if you lengthen the period afterward. Only a period set for chats or for all data affects local sessions.